Priya, a junior analyst at a small fund, tends to open Claude and ask one enormous question about a stock. She wants a repeatable routine that carries her from raw numbers to something her manager can act on.

Claude Academy's tutorial "Financial analysis workflows with Claude" recommends a three-phase approach for this. In the first phase, Retrieve, Claude pulls data from integrated sources. In the second, Analyze, Claude works through that information to generate insights. In the third, Create, it produces professional deliverables for decision-making.

For Priya, that means splitting her request into stages: ask for the figures, then ask what they show, then ask for the finished document. The structure mirrors traditional analytical workflows and ensures completeness while staying flexible enough for different analytical objectives.